Two requests to the Claude API can touch the same storage setting at overlapping times. If another request changes the setting while the current one is still running, the current request does not apply its change and leaves that setting as it is. The remedy has two steps: read the Workspace, then resend the request if the change is still wanted. In the beta External Storage endpoints this conflict is reported with HTTP status 409 under the error code `storage_changed_concurrently`.